# Troubleshooting: warnings and errors when starting the Claude Agent SDK for Python

The Claude Agent SDK for Python was called the Claude Code SDK before version 0.1.0, so some entries here refer to 0.0.x releases.

**Symptom: a warning about the Claude Code version appears.**
Version 0.1.1 added a validation step that checked for Claude Code 2.0.0 or later and displayed a warning when it detected something older, in order to prevent compatibility problems. Installing Claude Code 2.0.0 or higher satisfies the check. The same release brought the `PermissionResult` types into line with the latest control protocol.

**Symptom: you want the check gone.**
Version 0.1.4 introduced the environment variable `CLAUDE_AGENT_SDK_SKIP_VERSION_CHECK`. When it is set, the SDK skips the minimum version validation as it connects to Claude Code. This is recommended only if Claude Code 2.0.0 or higher is already installed. On an older build, some functionality may break.

**Symptom: an error says the working directory is missing.**
The SDK has raised an explicit error for a cwd (current working directory) that does not exist since version 0.0.16, so confirm that the path is really there. That release also allowed `query()` to take Message input in addition to string prompts.

**Symptom: a `ClaudeSDKClient` is created in one async context and used in another.**
`ClaudeSDKClient`, the class for bidirectional streaming conversation, arrived in 0.0.16. Version 0.0.22 removed the ability to run it in different async contexts, so keep each client within a single one.